A remote MCP (Model Context Protocol) server used from chat in the Claude app receives its connections from Anthropic's cloud, not from the user's own computer. It therefore has to be reachable over the public internet on port 443, the standard HTTPS port. Servers that sit on a private network, behind a VPN, or behind a firewall that blocks them won't connect.